An organization restricted to Linked billing must bill every Claude Messages API request to a customer. Doing so takes two settings: `billing_policy.bill_to` set to `"user_profile"`, and the customer's user profile given in the `anthropic-user-profile-id` header. A profile linked to the calling organization itself does not qualify. When such an organization sends a request that bills no user profile, or bills its own linked one, the API answers with status 403 and `error.details.error_code` equal to `linked_billing_required`.